Choosing an effort level, a speed or an inference geography for an agent in Claude Managed Agents changes how its model is written down. A plain ID string such as `"claude-opus-5-6"` has no room for those choices. Wrap the ID in an object instead, placing it under `id` and adding `effort`, `speed` or `inference_geo` beside it. That object is then passed as the required `model` field of `agents.create()`. When none of the three settings matters, the plain string is sufficient.